# Questions about tracing settings in the anthropic Python SDK

These answers cover the OpenTelemetry tracing built into the `anthropic` Python package. It is in beta, so span names and attributes can change between versions. A span is the timed record the SDK emits for each request.

**How do I see which settings a client is really using?**

Read `client.open_telemetry`. Settings can come from constructor arguments and from environment variables matching `ANTHROPIC_OPEN_TELEMETRY*`, and this property shows the result after the two are merged.

```python
import anthropic

client = anthropic.Anthropic()
print(client.open_telemetry)
```

**What does a client with no tracing arguments report?**

```python
{'propagation': True,
 'traces': {'enabled': True,
  'content_mode': 'metadata_only',
  'max_content_bytes': 750000}}
```

Tracing is enabled, and so is propagation of `traceparent`, the request header that lets the Claude API place its own spans under the SDK's. To collect the spans you still need `opentelemetry-sdk`, an exporter and a globally registered tracer provider, because `anthropic` depends only on `opentelemetry-api`, which records nothing by itself.

**Will my prompts show up in the spans?**

Not in `metadata_only` mode. Prompts and responses are left out. The spans do hold identifiers, timing and token counts, along with the names and descriptions of your tools and agents, so expect that descriptive text to reach your backend.

**Can one client opt out?**

Yes. Pass `open_telemetry=False` to its constructor, and spans are turned off for that client alone:

```python
traced = anthropic.Anthropic()
untraced = anthropic.Anthropic(open_telemetry=False)
```